"Why does Claude answer here when this channel never turned it on?" a manager at a gym franchise asks. The developer reads the Slack channel's settings through Terraform and sees only what the channel itself stores, which doesn't answer the question.

A Claude Tag channel or workspace inherits a setting that it doesn't store. To see the result, the developer adds one argument to the single-channel data source, `anthropic_beta_claude_tag_slack_channel`:

```hcl
include_inherited = true
```

The data source then reads the settings that apply after inheritance, instead of the stored ones. The single-workspace data source, `anthropic_beta_claude_tag_slack_workspace`, accepts the same argument.

For the manager's question, the relevant setting is `enabled`: Claude is on when no settings level sets it. These data sources use the Claude Tag API, which is in beta and available to Claude Enterprise organizations only.